**I found `was stopped after 10 seconds` in `main.log`, but the status line came back a bit later without me touching anything. Do I have to do something about it?**

Not in that case. The entry means the status line program reached the 10-second time limit that Claude Desktop on third-party (3P) sets, so the app stopped it and the line above the message box disappeared without an error for the user. Claude Desktop runs the program again at set moments, including when a turn ends and when the app regains focus. If the line shows up after a later turn finishes or after the user returns to the app, nothing needs fixing. You'll find this message among the `sessionStatusLine` entries in `main.log`, in the logs directory on the user's device.